**Q: We're about to turn on Chat and Cowork unified for our Claude Enterprise organization. Does it come with a new pricing model, and will I have to rebuild our spending caps?**

No on both counts. Chat and Cowork unified is the admin-settings name for the new unified Claude experience on Enterprise plans, where every conversation starts as a chat and continues in a cloud sandbox when a task needs to run code or work with files. Its pricing stays usage-based, and the spend controls your organization has today apply to it. Spend limits can be set at three levels: for the whole organization, for a group, or for an individual member. A limit you already placed on a group or a member continues to apply once they use the new experience.